Anthropic's June 5, 2026 article on Jared Sires says that the company ships product changes every 24 to 48 hours. Customer questions, it reports, tend to land on the most recent details: batch API SLAs (service-level agreements), prompt caching discounts, model pricing and SDK behavior. For Sires as an account executive, answering them well meant searching across Slack, Google Docs, internal knowledge bases and the developer documentation, and repeating that search day after day with slightly different facts.